An existing website or web app project can be updated later through Claude, or the user can carry on with it in Macaly's visual editor. Both options belong to Macaly Cloud, a plugin in the Claude marketplace. According to its listing, the plugin also supports previewing the work while it is being built, publishing it online, and connecting a domain of the user's own.